Suppose one workspace has been sending data to an S3 bucket, and you now point a second workspace at the same bucket on Claude Platform on AWS. Fresh objects in that bucket are not evidence that the second workspace's selection is in effect. Hold back real traffic and check with your Anthropic account team first. This is how the setup check for Enterprise Frontier Safeguards, currently in beta, handles a bucket that already receives data.